`ref` is the path field of every attachment entry in `/claude-api hillclimb` eval results and traces for a Claude app. Its value should be relative to the flow root, the directory containing variant folders such as `baseline` and `v2`:

```json
{"kind":"html","ref":"v2/out/case_3.html"}
```

The convention applies to both report types. The full viewer renders the referenced file. The lite report renders nothing, so its users open the referenced file directly.